**`feedback-bundles/` in Claude Code**

`~/.claude/feedback-bundles/` contains redacted transcript archives produced by the `/feedback` command. Claude Code writes them when you are on a third-party provider or when no Anthropic credentials are configured. The archives are meant for sending to your Anthropic account team. They are deleted once they are older than `cleanupPeriodDays`, the retention setting that defaults to 30 days.